Suppose a record arrives from `GET /v1/compliance/activities` with an activity kind your code has never seen, plus a few extra fields. The right response is to let the record through with its unknown label intact and to skip the extra fields. An unfamiliar performer kind gets the same treatment. Anthropic calls this building forward-compatible handlers for the Claude Compliance API Activity Feed: unrecognized `type` and `actor.type` values are passed along and unexpected fields are ignored, so the release of new activity types does not break the integration.